A hotel-operations assistant has grown to a large set of tools covering bookings, housekeeping and billing. Its C# developer wants Claude to look up the relevant tools by pattern and was sketching a custom keyword filter for the job.

Tool search on Claude Platform fits this need. The Anthropic C# SDK offers the regex variant as `ToolSearchToolRegex20251119`. One detail is easy to miss: its `Type` property must be set explicitly, to `ToolSearchToolRegex20251119Type.ToolSearchToolRegex20251119`. The object is then wrapped in a `ToolUnion` for the request's `Tools` list:

```csharp
new ToolUnion(new ToolSearchToolRegex20251119
{
    Type = ToolSearchToolRegex20251119Type.ToolSearchToolRegex20251119
})
```

Tool search is non-beta, so the hotel assistant stays on `client.Messages.*` and takes its request types from `Anthropic.Models.Messages`.